**Where to put a system prompt in a Claude Messages request**

A developer building a `POST /v1/messages` call already has the `messages` array for the conversational turns and may also want to give Claude a system prompt. The Claude Messages API offers a separate field for that purpose at the top level of the request body. To include the system prompt, you can use the parameter named `system`.